A new design system in Claude opens as an empty page that asks "Not sure where to start?" and shows a card for each way to fill it in, such as Sync from GitHub, Build from connectors and Upload brand files. Choosing a card gets Claude started in the conversation beside the page. Upload brand files works a little differently: the person adds files first and then chooses Create design system. Design systems are in beta on Pro, Max, Ultra, Team and Enterprise plans and unavailable on Free.